**Splunk and the Claude for Government Compliance API**

Splunk can receive audit events from the Claude for Government Compliance API, but no separate Splunk add-on exists for it. The reference implementation for a Splunk HTTP Event Collector job is the scheduled polling pattern: a small worker calls the API at a fixed interval, requests `since=<watermark>`, follows `after_id=<last_id>` until `has_more` is false, forwards each event, and stores a time watermark so that the next run resumes in the right place.